What follows the 5 decides which Opus a Claude API request reaches. With nothing after it, the user means Claude Opus 5, and the ID is `claude-opus-5`. "Opus 5.5" leads to `claude-opus-5-5`, and "opus 5.6" leads to `claude-opus-5-6`. The three IDs are distinct, so a settings menu that offers the whole Claude Opus 5 line needs three separate entries.